When filling a multiagent roster in Claude Managed Agents, a developer can name an agent by its ID string or give a versioned reference with `BetaManagedAgentsAgentParams`. The roster also accepts `self`, through `BetaManagedAgentsMultiagentSelfParams`, and an advisor, through `BetaManagedAgentsAdvisorParams`. The beta Sessions API groups these four options in one union, `BetaManagedAgentsMultiagentRosterEntryParams`.